The **Your own CA** option of a Claude Enterprise MCP tunnel has an early deadline: replace the certificate authority (CA) more than 90 days before it expires. Its expiry date is on the tunnel's page in claude.ai, but the page's warning shows only 30 days ahead, which is too late for this option. The server certificate's date is found in your install, where you check that renewal runs.